**Q: 401 on a flagged message read (Safety Cases API, Claude Platform). I figure it's a blip, so I'll just keep retrying?**

Retrying isn't the fix here. A 401 on a message read means the credential is invalid, expired or revoked, and you need to get a new one.

On Claude Platform, the credential in question is an access token for flagged messages. Obtain a fresh one, then check your environment. If the `ANTHROPIC_AUTH_TOKEN` variable still holds an old token, clear it:

```bash
unset ANTHROPIC_AUTH_TOKEN
```

Then repeat the read with the new access token for flagged messages.